**Q: I'm trying to follow the StockPilot workshop and I'm a bit lost on the files. Where does the weekly report get its stock numbers and its list of open orders?**

Three files supply those parts of the report in the StockPilot weekly-report skill (anthropics/cwc-workshops). Stockouts and low stock come from `/mnt/user/data/stock_levels.csv`, using only the rows with the latest date, joined with `/mnt/user/data/products.csv`. Open purchase orders come from `/mnt/user/sinks/purchase_orders.jsonl`. Watch the paths as you write the script: the two CSV files are under `/mnt/user/data/`, while the purchase order file is a JSONL file under `/mnt/user/sinks/`.